On a current usage-based Claude Enterprise plan, billing at API rates begins with the very first token a member uses. Because such a plan includes no usage allowance, members never reach a point where an allowance is exhausted. That is why these plans have no role for usage credits, the feature that Team and seat-based Enterprise organizations use to keep members working after their seat's limit is reached.